Noor, a city council aide, is about to have Claude analyze her writing style. She expects to correct it many times over the coming weeks, fixing a greeting here and a sign-off there, and she does not want those fixes scattered away from the original profile.

When building a /my-voice profile in Claude Cowork, the step that handles this is creating a project. /my-voice is a personal skill holding a profile of how she writes, and the project keeps that voice profile and her later corrections attached.

The advice holds whichever way the samples arrive. Noor might add connectors so Claude reads her sent mail directly, or she might export a folder of sent emails and documents and point Claude at it. The working folder is optional in this workflow, but a project is recommended on both routes.